**What should a healthy audit log look like for our own encryption key?** *Hi! We attached a key to a busy Claude Platform workspace on Enterprise Frontier Safeguards this morning, and I'm not sure what to expect.*

Once your customer-managed key takes effect, its audit log shows calls from Anthropic. On a workspace that already serves traffic, that can take up to a day after you save. Don't expect the entries to line up with your traffic, because there isn't one call for each request. Apart from calls by your own team, every entry should come from the identity that the setup page for your key's service names. Any other caller should go to your Anthropic account team. Enterprise Frontier Safeguards (EFS) is currently in beta.